A backend engineer at a travel startup logs only the HTTP status when her job fails to change a Slack channel's Claude Tag settings. The log fills with lines that say 403 or 404, and nobody can tell one failure from another.

More detail is in the response body. The Claude API's beta Update Slack Channel endpoint, `POST /v1/organizations/claude_tag/slack_channels/{id}`, reports its specific error codes as the value of `error.details.error_code`. Several codes share a status: `api_key_scope_missing` and `claude_tag_writes_not_enabled` both arrive with 403, for instance, so the status alone can't separate them.

Her job should record `error.details.error_code` alongside the status and branch on it. It also needs a fallback path, because this method, like any other in the Claude API, can return the general HTTP errors as well as its own codes.